`try`/`finally` guarantees cleanup in Anthropic's Python async tool loop for the Claude Messages API, where slow tools run in the background. The cleanup gathers unsent results with `take_finished(0)`, appends a failed result per call still running, clears the tracking state, stops the work, and hands anything unsent to `add_results`, the helper that stores results in `messages`.

```python
def end_running_calls() -> None:
    unsent = take_finished(0)
    stopped_text = (
        "This tool call was stopped before it finished. Its outcome is unknown."
    )
    for tool_use_id in running:
        unsent.append(
            {
                "type": "tool_result",
                "tool_use_id": tool_use_id,
                "content": f"{packages[tool_use_id]}: {stopped_text}",
                "status": "failed",
            }
        )
    running.clear()
    packages.clear()
    stop.set()
    executor.shutdown(wait=False, cancel_futures=True)
    if unsent:
        add_results(unsent)


try:
    run_loop()
finally:
    end_running_calls()
```